# Looking up one tag key your organization defined in claude.ai

An administrator at an eligible Claude Enterprise organization may have the ID of a single project tag key that the organization set up in claude.ai and want its record. The request is an HTTP GET to the `project_tag_keys` path under `/v1/organizations/apps`, with the ID appended:

```
GET /v1/organizations/apps/project_tag_keys/{project_tag_key_id}
```

In the Claude API this operation is named Get Project Tag Key. It belongs to the beta Admin API for project tags, so the request carries `anthropic-beta: ce-project-tags-2026-10-09` and authenticates with an organization-level Admin API key scoped to `read:project_tags`.